An environment variable in a construction-estimating app holds `1759178010641129`, a long number marking which revision of the bid-formatting instructions Claude should load. The team is leaving the preview release and wonders what belongs there now.

That number is an epoch-microsecond version string from the `skills-2025-10-02` beta of the Claude Skills API. When migrating, replace every stored value of this kind with the version's `id` (which looks like `skver_...`) or with `latest`. A Skill reference in a Messages request accepts a version ID, `latest`, or, for Anthropic Skills, the catalog version. Pinning an ID suits production, because `latest` picks up each new upload immediately. In Python, the `container` value becomes:

```python
container = {
    "skills": [
        {
            "type": "custom",
            "skill_id": "skill_01AbCdEfGhIjKlMnOpQrStUv",
            "version": "skver_01AbCdEfGhIjKlMnOpQrStUv",
        }
    ]
}
```